**Decision Guide: Choosing a Quality for Each Video Tile in the Zoom Video SDK**

The recommendations below come from the HD Video Resolution guide in the partner-built Zoom plugin for Claude.

**Does the device support HD?** Ask the stream before planning around 720p or 1080p:

```javascript
const capabilities = await stream.getVideoCapabilities();
console.log('Max resolution:', capabilities.maxResolution);
console.log('HD supported:', capabilities.hdSupported);
```

**Which layout is on screen?**

- Speaker View gives the active speaker 720p or 1080p and everyone else 180p.
- A 3×3 gallery uses 360p for all participants.
- A 5×5 gallery uses 180p for all participants.
- Small thumbnails use 180p.

**How many HD streams does the plan need at once?** The Video SDK enforces strict concurrency limits. Two 720p streams is the maximum, and trying for a third produces `Errors_Wrong_Usage`. A single 1080p video is all that can be rendered at any moment.

**Is the container large enough?** The guide recommends 1280 × 720 for 720p in speaker view and a minimum of 720 × 411 for 720p in gallery view. For 1080p it recommends 1920 × 1080 and marks that size as speaker view only.

**How is the choice applied?** Quality is expressed with the `VideoQuality` enum:

| Name | Value |
|---|---|
| Video_90P | 0 |
| Video_180P | 1 |
| Video_360P | 2 |
| Video_720P | 3 |
| Video_1080P | 4 |

Pass the chosen member to `attachVideo`, or to `renderVideo` when drawing to a canvas:

```javascript
await stream.attachVideo(userId, VideoQuality.Video_720P);
// or
await stream.renderVideo(canvas, userId, 1280, 720, 0, 0, VideoQuality.Video_720P);
```